**Decision Guide: Auto Mode or Your Own Review in Claude Code?**

Auto mode lets Claude Code proceed without approval prompts by routing every tool call through a classifier aimed at irreversible, destructive, or outside-the-environment actions. Three questions, drawn from Anthropic's August 7, 2026 article, help in choosing when to rely on it.

**Is the change a high-stakes one to production infrastructure?**
If so, Anthropic recommends that you still review Claude's actions yourself. The company believes auto mode lowers risk for most users, but it states that the mode relies on classification systems and therefore does not eliminate risk.

**Does the work end in something an engineer will review?**
Adobe's case has this shape. Anthropic reported that the merchandising platform team, responsible for accurate and current pricing and promotional pages on Adobe.com in 90+ countries and 30+ languages, created an agentic loop that builds and verifies those pages. Because the loop ran in auto mode, engineers were handed finished pull requests (PRs) to review.

**Was auto mode on by default for you?**
For two groups it was not as of August 7, 2026: Enterprise users, and anyone accessing Claude Code via the Claude API. Both had to opt in. Anthropic said at the time that it planned to make auto mode their default in the coming month and that it would notify Enterprise admins before doing so.

**Acting on the answer.** To move between permission modes, press Shift+Tab when working in the CLI. On the desktop app, the mode dropdown does the same job.